Migrating from Claude Opus 4.5 to Claude Opus 5.6 changes how thinking is controlled. With the newer model, the amount of thinking is the model's own choice, guided by the effort parameter, and that approach is called adaptive thinking. With the older model, thinking is set manually through `budget_tokens`, while effort on the Claude API sits at `high` by default. The manual mode on Claude Opus 4.5 is named extended thinking.